**Q: I'm seeing `workflow_run.created` in my session's event list and I never created any workflow. What is this, and how do I tell which later events belong to it?**

The agent created it. In Claude Managed Agents (beta), a workflow run is background work that the session's agent starts, and it executes a plan, which is a program the agent wrote. The `workflow_run.created` event is emitted once per run and comes before any of that run's other `workflow_run.*` events, such as `workflow_run.status_running` or `workflow_run.status_ended`. To group events by run, use `workflow_run_id`: the same value appears on all of the run's `workflow_run.*` events. The separate `id` field belongs to the individual event.